A public library's ask-a-librarian chat uses message threads in the Claude API. Patrons researching local history keep one conversation going for weeks, and the developer plans to add code that requests a summary whenever a patron closes a topic.

That plan describes compaction on demand, in which the app sends a request and Claude returns a block summarizing the older turns. It is Anthropic's usual recommendation, but only where it is available, and it is not available with message threads. Threads are covered under the other kind, compaction at a token threshold. There the developer sets a trigger, and the API compacts when input tokens reach it, inside the request that crosses the line. Both kinds are in beta. The library app gives up choosing the exact moment and cannot run the summary in the background, but it needs only one parameter on its ordinary requests.